**Enterprise Data Controls: is that just EFS under another name? Does it count as ZDR?**

It's a separate option, and it isn't Zero Data Retention (ZDR). Enterprise Data Controls is a set of features for workspaces that are eligible for Enterprise Frontier Safeguards (EFS, in beta) but use Anthropic-managed storage instead. You can attach a customer-managed key (CMEK), and on Claude Platform (the Claude API, set up in the Claude Console) you can also turn off Anthropic Human Review, in which a small, specialized Anthropic team can review monitoring findings.

Anthropic continues to store your Sealed Safety Data, meaning the encrypted prompts, responses, and model reasoning. For that reason the setup is neither EFS nor ZDR. EFS writes that data to storage that you own. Attaching a key is permanent and turns off some features.